**An invoice assistant that overwrote its own history**

A bookkeeping assistant for freelancers asks Claude to condense older messages while the user keeps typing. Its code replaces those messages with whatever comes back, and one afternoon a user's expense discussion was replaced by something that was no summary at all.

The app uses background compaction (Messages API, beta header `compact-2026-09-04`, select models), in which a summary request runs alongside the conversation. The missing step is a look at `stop_reason`. Only the value `"compaction"` means a compaction block, the summary, was produced. With any other value there is no block, and the history must stay exactly as it was. The ordinary compaction loop, which waits for its summary, applies the same test. In Python:

```python
def swap_in(history, summary, sent):
    if summary.stop_reason == "compaction":
        history[:sent] = [{"role": "assistant", "content": summary.content}]
```

`sent` is the number of messages that the compaction request held.